**My phone is locked, but my widget's message text is still readable. Isn't that hidden automatically?**

It isn't automatic. In a custom Claude for iOS widget (in beta on Pro, Max, and Ultra), Claude tries to mark values such as money, health, and messages as private. iOS hides those marked values on a locked device only if you turn off Lock Screen Widgets in Settings > Face ID & Passcode. With that setting on, they stay visible.

The marking isn't guaranteed either. Claude can miss some values, so look at the widget while your iPhone or iPad is locked to see what it still shows.